After expanding from Spain into Portugal and France, a car-sharing startup kept one Claude-based ticket router for all three markets. Its dashboard shows a single accuracy figure, dominated by Spanish tickets, and the French-speaking agents say that they receive misrouted work.

The criterion to add is multilingual handling, which assesses Claude's ability to route tickets accurately in multiple languages. Claude's multilingual capabilities let it classify tickets in various languages without separate models or extensive translation processes, and this metric checks how well that works on the startup's own tickets.

The developer measures routing accuracy (the share of tickets sent to the right team on the first try) separately for Spanish, Portuguese and French. Spanish is the primary language and serves as the reference. The aim is a drop in accuracy of no more than 5–10 percent for the non-primary languages.